The "What If the Scaler Built This" plugin, by Lex from SigmaStudioz, is described in its Claude marketplace listing as a way to change the scale of a plan before committing to it. The listing names four things to look at. The first is the smallest real test that can fail, and the second is the multiple at which the plan breaks. The third is isolated parts rolled out in waves. The fourth is a runaway check on automation that acts alone.